AWS Bedrock, according to the `claude-for-msft-365-install` setup guide, no longer has a per-model access page and enables serverless models by default. Two one-time steps remain. Anthropic models need a use-case form per account, and submitting it from an AWS Organization's management account covers the member accounts. Each model is also subscribed through AWS Marketplace the first time an identity with `aws-marketplace:Subscribe`, `ViewSubscriptions` and `Unsubscribe` permissions invokes it in the account. The `ClaudeBedrockAccess` role used by the Claude Office add-in has none of these, so an admin who has them makes the first call.